A newer release of the sandbox software is out, and Diego, the only operations engineer at a logistics startup, wonders whether he must reinstall everything to get it.

An upgrade in place does it. The self-hosted sandboxes of Claude Managed Agents on Kubernetes are a release of the Helm chart `cma-sandboxes`. Diego passes the newer release's version and the settings file he already uses:

```sh
helm upgrade cma oci://us-docker.pkg.dev/anthropic-public-registry/sandboxes/charts/cma-sandboxes --version <newer version> --namespace cma -f cma-values.yaml --wait
```

Afterwards he runs `preflight` again, built from that newer release's tag. If his file pins image digests or sets `image.tag`, those values must move to the newer release as well, or the old images keep running. On EKS, any release after the first also needs `--set runtimeClass.create=false` on the upgrade. On GKE, he first checks whether the move to the `v1beta1` Agent Sandbox API applies.